**`execute_action` and `action_result` messages**

`execute_action` and `action_result` are the request and the outcome report for running an action in the Actions Specification (v2) of the Claude Agent SDK email-agent demo. The client sends `execute_action` over WebSocket, naming an action instance (a template that the agent filled in with parameters) by its `instanceId` and adding the `sessionId`. The server then sends `action_result`, which has the same two fields plus a `result` of type `ActionResult`.

```typescript
// Client → server
{
  type: "execute_action",
  instanceId: string,
  sessionId: string
}

// Server → client
{
  type: "action_result",
  instanceId: string,
  result: ActionResult,
  sessionId: string
}
```